**What a request for `openid` alone leaves out**

An authorization request whose only scope is `openid`, sent with no nonce, produces an ID token without three claims in signing in with Claude (beta). Adding the `email` scope brings the `email` claim. Sending a nonce value brings the `nonce` claim. Adding the `profile` scope brings the account's full name, provided that the account has one, in the `name` claim.